**Q: How much uptake did Notion's External Agents feature get early on?**

A: Three weeks after Notion, the collaborative AI workspace, launched External Agents, its customers had created about 18,000 Claude agents. Notion product manager Eric Liu, speaking with Anthropic in a customer Q&A, added that those agents had done about 140,000 steps. He said the pace caught the team off guard in a good way: "We were pleasantly surprised by how quickly it ramped up, with very little marketing." Liu also noted that a large percentage of the people creating agents in Notion were by then creating Claude agents. Notion built the feature on Anthropic's Claude Managed Agents.